Detecting that something has gone wrong remains the job of a team's deterministic alerting, even after Claude joins the incident channel through Anthropic's oncall-kit. None of the scheduled routines set up by the kit is a detection routine. When a service is about to launch with no alerts, the answer is a set of proposed starter rules, following `templates/routines.md`. This boundary is stated in Phase 4, Install, of the kit's `oncall-setup` skill.